Forty copies of the opening turn travel to the Claude API over the course of a 40-turn agentic task. The reason is that a request carries more than the newest message. Along with it go the system prompt, the tool definitions and all the turns that came before, so each request is larger than the last. This resending of the entire growing conversation happens on every turn of the agent loop.